**Q: I'm building a little dashboard for our self-hosted environment and would love to show more than a status word for each job. Does a work item carry anything about its lifecycle?**

It does. A work item is a unit of work in a self-hosted environment, and the Claude API's beta Get Work Item endpoint, `GET /v1/environments/{environment_id}/work/{work_id}`, returns one as a `BetaSelfHostedWork` object. The example response includes six lifecycle fields:

- `created_at`
- `acknowledged_at`
- `started_at`
- `latest_heartbeat_at`
- `stop_requested_at`
- `stopped_at`

They sit at the top level of the object, next to `state`, whose example value is `"queued"`. Stopping is covered by two separate fields, `stop_requested_at` and `stopped_at`, so your dashboard can give each its own column.